**Update Claude Code Managed Settings Configuration**

Update Claude Code Managed Settings Configuration is a Claude API endpoint, called as `POST /v1/organizations/claude_code/managed_settings/configuration`. It changes an organization's Claude Code managed settings mode (`organization` or `rbac_groups`), the precedence order of the RBAC Groups that have settings, or both. Whatever the request changes is applied in one atomic write. The endpoint belongs to the Claude Code Managed Settings API, which is in beta, is limited to Claude Enterprise organizations and requires the header `anthropic-beta: ce-claude-code-managed-settings-2026-10-06`.